Work on individual map layers in Felt, the interactive mapping platform, is covered by several tools that Claude can use. Their names point to their jobs: getting a map's layers (`get_map_layers`), getting and updating layer properties (`get_layer_properties`, `update_layer_properties`), deleting a layer (`delete_layer`), duplicating one to a map (`duplicate_layer_to_map`), inspecting columns (`inspect_layer_columns`) and polling processing status (`poll_layer_processing_status`). All seven belong to the Felt Maps plugin on the Claude marketplace.